Getting more interesting user interfaces out of Claude is the aim of one file in Anthropic's AWS re:Invent 2025 demo code. Its premise, stated for Claude in general with no model version given, is that targeted prompting dramatically improves frontend generation. It supplies blocks of prompt text for this, any of which can be used to produce more interesting frontend output. The file is `FRONTEND_AESTHETICS_GUIDE.md`, kept in the `prompts/` folder of the archived, unmaintained GitHub repository `anthropics/riv2025-long-horizon-coding-agent-demo`.